**Q: Post-restore on Kubernetes, self-hosted Claude Managed Agents: `helm upgrade` on the server chart reported a failure, but the servers show ready. Can I ignore it? And does autoscaling change anything?**

Don't ignore it. A failed `helm upgrade` has to be fixed before you continue, even when the servers are ready.

Autoscaling does change the procedure. With it enabled, the usual `helm upgrade` doesn't start servers that were stopped, and you need the separate two-step procedure for autoscaled servers to bring them up.

At this stage, touch the server chart only. Upgrading the sandbox chart starts sandboxes, and the restore has undone every pause made after the backup. Leave the sandbox chart until you have paused agents again, redone later changes, copied the `/workspace` files at risk and set `dispatcher.retentionDays` to `0`.